**`workflow.run_id` and `workflow.name` telemetry attributes**

`workflow.run_id` and `workflow.name` are OpenTelemetry (OTel) attributes that arrived in Claude Code 2.1.202 on July 6, 2026. Claude Code attached them to the telemetry emitted by workflow-spawned agents, meaning the agents that a workflow starts. Their stated purpose was to let the activity of a workflow run be reconstructed from OTel data.